Learners phrase their requests in their own words, so a coding agent building a Claude Managed Agents project has to work out which part they mean. Someone who asks for a postmortem PDF wants Part 4, someone asking for memory wants Part 3, a request for multiagent or a team of investigators signals Part 2, and "start" or "get the agent online" signals Part 1. Saying "next" selects the lowest-numbered part still left as an unimplemented stub. This rule, "Match the intent, not the wording", comes from AGENTS.md in Anthropic's "Ship Your First Managed Agent" workshop.